A developer who points a tunnel route at an MCP server on a loopback address will find that the proxy does not dial it by default. The proxy in an MCP tunnel on Claude Platform, a research preview feature, starts out allowing the RFC1918 private ranges only, and loopback is not one of them. For local testing, and only for that, the fix is a `127.0.0.0/8` entry under `upstream.allowed_ips`. Remember that defining this list discards the default ranges unless you include them again.